**Where each S3 value goes in the Python request**

The account ID, bucket name and region that a customer sends for an Amazon S3 bucket all go inside one dictionary, next to `"type": "aws"`. The customer's user profile ID stays outside it as `user_profile_id`, and it must be sent now because it can't be set later. For Enterprise Frontier Safeguards (EFS) on Claude Platform, the Python SDK method that accepts them is `client.beta.organization.external_storage.create`.

```python
import anthropic

client = anthropic.Anthropic()

customer_bucket = {
    "type": "aws",
    "account_id": "444455556666",
    "bucket_name": "exampleco-claude-retention",
    "region": "us-east-1",
}

storage = client.beta.organization.external_storage.create(
    display_name="Example Co retention",
    user_profile_id="uprof_011CZkZCu8hGbp5mYRQgUmz9",
    provider_config=customer_bucket,
)

print(storage.id, storage.status.type)
```